An engineer at a hospital analytics group has built a workflow in which clinicians click yes or no on each extracted value. She wonders whether those clicks are worth keeping once the review is over.

According to Anthropic's clinical-note-extract skill, part of the healthcare plugin in the anthropics/healthcare repository, they are. The skill's review table shows each value with its span, the verbatim note text behind it, so a reviewer can accept or reject every row. Its instruction to Claude is conditional: "If you are running inside a pipeline that captures accept/reject, those decisions are the gold labels for evaluating and improving this skill — preserve them." Gold labels here are the reviewers' verdicts, used as the reference for judging the extraction. The engineer's workflow captures such decisions, so the condition is met and the skill tells Claude to preserve them.